Answers that rest on the most up-to-date information available require data that did not exist, or was not available, when Claude was trained. Claude can't reach such data by default, so an application has to fetch it and hand it over when Claude asks. Two listed benefits of tool use, real-time information and dynamic responses, describe what Claude gains from this arrangement.